# How to manage a tunnel, its token and its certificates with the Anthropic TypeScript SDK

Tunnels are a beta resource under `client.beta.tunnels`. In the code below, `client` is the SDK client and each spread object stands for the parameters of that call.

**1. Create or find the tunnel.** `create` posts to /v1/tunnels and `retrieve` reads GET /v1/tunnels/{tunnel_id}. Each returns a `BetaTunnel`. To browse tunnels, call `list` (GET /v1/tunnels), which returns a `BetaTunnelsPageCursor`.

```ts
await client.beta.tunnels.create({ ...createParams });
await client.beta.tunnels.retrieve(tunnelID, { ...retrieveParams });
```

**2. Work with the token.** Reveal it with `revealToken` or rotate it with `rotateToken`. Both are POST requests, to /v1/tunnels/{tunnel_id}/reveal_token and /v1/tunnels/{tunnel_id}/rotate_token, and both return a `BetaTunnelToken`.

```ts
await client.beta.tunnels.revealToken(tunnelID, { ...revealParams });
await client.beta.tunnels.rotateToken(tunnelID, { ...rotateParams });
```

**3. Add and list certificates.** Pass the tunnel ID first. On the path /v1/tunnels/{tunnel_id}/certificates, `create` sends POST and returns a `BetaTunnelCertificate`, and `list` sends GET and returns a `BetaTunnelCertificatesPageCursor`.

```ts
await client.beta.tunnels.certificates.create(tunnelID, { ...certParams });
await client.beta.tunnels.certificates.list(tunnelID, { ...listParams });
```

**4. Act on one certificate.** Here the first argument changes to the certificate ID. `retrieve` calls GET /v1/tunnels/{tunnel_id}/certificates/{certificate_id}, and `archive` posts to the same path plus `/archive`. Each returns a `BetaTunnelCertificate`.

```ts
await client.beta.tunnels.certificates.retrieve(certificateID, { ...getParams });
await client.beta.tunnels.certificates.archive(certificateID, { ...archiveParams });
```

**5. Archive the tunnel.** `client.beta.tunnels.archive(tunnelID, { ...params })` posts to /v1/tunnels/{tunnel_id}/archive and returns a `BetaTunnel`.